**A malformed gateway address in managed settings**

A typo in the cloud gateway address doesn't disable the whole managed settings file in Claude Code. The sign-in screen reports that the URL is invalid, while everything else in the file stays in force. To fix it, write the address as one string holding a complete URL, scheme and all, such as `https://claude-gateway.example.com`. The key that carries it, unset unless someone configures it, is `forceLoginGatewayUrl`, shown here in `managed-settings.json`:

```json
{
  "forceLoginGatewayUrl": "https://claude-gateway.example.com"
}
```